Each tool run that an Anthropic SDK carries out for Managed Agents can be traced with OpenTelemetry, provided the SDK is the Python, TypeScript, or Go one. The run may happen in a sandbox that you host, or it may be handled by the SDK's runner for session tools. Two components match those cases: the environment worker, which traces the tools it runs in a self-hosted sandbox, and the session tool runner, whose every tool run the SDK traces.